At Deepgram, Claude adoption ran ahead of any official plan before the company formalized access. Engineers went from personal API keys to Claude Max subscriptions that they paid for out of pocket. Kris Efland, Deepgram's VP of Engineering, commented on the situation: "If your best people are paying out of pocket to get around your limits, you've already lost more than the license would've cost."